A bicycle workshop runs one Claude Fable 5.1 assistant on several bench tablets, multiplexing all chats through a single store. On long repair jobs the Claude API sometimes reports pattern `foreign_prefix`, kind `unrelated`. On short chats the same shop sees `multiple` / `system_and_tools_changed`, and the mechanic-turned-developer suspects two separate bugs.

They can be one. Preserved thinking checks each replayed thinking block against the conversation before it, and `foreign_prefix` means the block came from another conversation altogether. It shows on long conversations; a short one reports the ordinary `multiple` / `system_and_tools_changed` instead. Comparing request pairs gives no diff to read, because the block belongs to a different conversation.

The fix is in the session keying. Inspect session keys and the shared store so that each tablet's chat loads only its own blocks.